**No second stage, and review comments go directly to developers. What's a good way to describe the cutoff so Claude Opus 4.8 trims its own list?**

Describe the cutoff in terms of consequences. When Claude Opus 4.8 self-filters in a single pass, be concrete about the reporting threshold instead of relying on a qualitative term such as "important." For example:

```text
report any bugs that could cause incorrect behavior, a test failure, or a misleading result; only omit nits like pure style or naming preferences.
```

This wording draws both sides of the line. Three outcomes qualify a bug for the report: incorrect behavior, a test failure, or a misleading result. The only things left out are nits, meaning trivial remarks such as pure style or naming preferences.